**Q: I like the `/security-review` command in Claude Code, but our org has its own opinions about what counts as a false alarm. Am I stuck with the default behavior since it's built in?**

You aren't. The default `/security-review` command is designed to work well in most cases, and it can also be customized for specific security needs in two steps:

1. Copy `security-review.md` from the `.claude/commands/` folder of the anthropics/claude-code-security-review repository into your own project's `.claude/commands/` folder.
2. Edit `security-review.md` to customize the security analysis.

The repository's README offers an example that matches your case: adding organization-specific directions to the false positive filtering instructions, which govern the findings that get filtered out as noise.